Tseha, a product in the Claude marketplace that delivers an organization's development standards, is meant to change where Claude gets its details about a design system. According to Tseha's listing, once Tseha is connected Claude queries it for live, organization-specific information before writing any code. The listing contrasts this with guessing component names, props or design values from training data.